An equity research associate has just finished installing S&P Global's add-on in the Claude desktop app. She isn't sure whether she has to memorize commands, and her firm uses its own templates and vocabulary.

No memorizing is needed. According to its README, once the S&P Global Plugin is installed in Claude Cowork, its skills activate automatically when relevant, so she can describe what she needs in natural language, such as "Give me an earnings preview for Salesforce." To invoke a specific skill explicitly, she types `/` in the chat and sees the available commands.

To fit the plugin to her firm's workflows, templates or terminology, she clicks **Customize** while viewing the installed plugin. The README encourages this, calling the defaults "a starting point, not a prescription."